**An agent image that never starts and reports nothing**

A container that fails to start on AWS Bedrock AgentCore, with no error in GitHub or CloudWatch, may have been built for the wrong architecture. A Docker build with no platform flag produces an amd64 image, while AgentCore runs on Graviton and needs ARM64. LEARNINGS.md in the `anthropics/riv2025-long-horizon-coding-agent-demo` repository records this setup problem and says always to build as follows, replacing `<ECR_URI>` with your ECR repository URI:

```bash
docker build --platform linux/arm64 -t <ECR_URI>:latest .
```